A Go service that submits batches to the Messages API needs Go docs, for that surface, about batches. Claude loads just that slice, an approach called progressive disclosure, so context is not spent on unrelated material. The full set it draws from is up to date and covers both the Messages API and Claude Managed Agents (beta) in cURL, Ruby, PHP, Java, Go, C#, TypeScript, and Python. That set is packaged as the `claude-api` Agent Skill.